**Odd bug: I delivered the late result, and Claude called `wait` again and never reported it. The assistant turn just before it has empty `content`. Related?**

It can be. With async tools on the Claude API, the response that ends the turn while a call runs can be empty, meaning that its `content` has no blocks. The API accepts that response in `messages` with the late result (the call's delayed `tool_result`) after it, so no error warns you. Claude might then call the wait tool and not report the result.

Leave empty responses out of `messages`. If your loop stores every response automatically, add a check for zero content blocks before it appends. Sending a result after a response that you left out has its own handling.